**Q: What does the employment-legal plugin actually pull out of the old termination memos and offer letters I share at setup?**

The cold-start-interview skill in Anthropic's claude-for-legal repository mines these seed documents for your team's real practice. It extracts what got checked on terminations, what high-risk flags look like in practice, the offer letter format and standard restrictive covenant language, and the severance agreement format for the termination-review skill to match. It also looks for patterns in what the team actually approves versus what the policies say.

Those findings feed /termination-review and /hiring-review. Both skills then draw your house format, severance posture and high-risk patterns from your own documents rather than from a generic template.